Upkeep traffic such as the heartbeat, the notification listener, and the `migrate` command can each get a separate connection string on a self-hosted Claude Managed Agents server that stores data in PostgreSQL (`store.backend: postgres`). In that order, the settings are `store.control_database_url`, `store.listen_database_url`, and `store.migrate_database_url`. All three are optional, and any that you leave out takes the value of `store.database_url` (`CMA_STORE__DATABASE_URL`). Keep in mind that neither the listener's connection nor the one that `migrate` uses works through a transaction-mode connection pooler.